**Delivering Claude Code hook input to a script or a web endpoint**

Event data can reach your code in two ways that share one JSON output format. A shell script takes the event's JSON on stdin and signals its result with exit codes and stdout; that is a command hook, `type: "command"`. A service at a URL takes the JSON as the body of a POST request and puts its result in the response body; that is an HTTP hook, `type: "http"`.